A pre-launch review at a genealogy research helper turns up this list of sign-in callbacks: one on `auth.example.com`, one on `127.0.0.1`, and a homepage at `https://www.example.com`. The reviewer wonders whether the mix is allowed and whether anything else is missing.

For a Linked billing app in the Claude Platform OAuth beta, each redirect URI must be on the homepage's hostname minus any leading `www.`, or on a subdomain of it. Here that hostname is `example.com`, so `auth.example.com` passes. The `127.0.0.1` callback passes too, because local redirect URIs (`localhost`, `127.0.0.1`, `[::1]`) are exempt. The rule also falls away when domains that the organization already proved cover the homepage and every redirect URI that isn't local.

The second check is client authentication. Until it's set up, the app can't be published at all.